# How to hand model choice back to users in Claude Desktop's Code tab

When a model in the Code tab's model picker carries the label **Set by admin**, your managed settings have set it through the `model` key. While the label shows, a new local session puts that model ahead of the user's last pick, provided the user can select it. Users remain free to switch to another model for a session.

To stop setting the starting model:

1. Delete the `model` key from each managed source that sets it.
2. Ask users to restart Claude Desktop.
3. Ask each user to pick a model before sending the first message of a session, and to do so in each folder they use. Until they do, new sessions can still start on the model you removed.
4. Check whether your organization default model overrides user selection. If it does, new local sessions start on that default whenever the user can select it, even though a managed `model` takes precedence in the terminal. To let users choose, turn off **Always start with the default model and effort level** in **Organization settings > Models**, and also in each custom role that has its own default.

**If you keep both `model` and the override.** Local scheduled tasks follow their own rule. A task whose model is left on **Default** starts on your `model` value when it runs on schedule or from **Run now**. It starts on the organization default instead, if the user can select that, in two situations: your model isn't available to that user, or the app is older than Claude Desktop v5.9827.0. A run that starts as the app opens is a separate case.